**The `budget` field of a Managed Agents deployment**

`budget` on a Claude Managed Agents (beta) deployment can be a limit, an object with `type` set to `"limit"` and a `max_list_cost` made up of an `amount` and a `currency`. The amount is a string counted in cents, so `"2500"` with currency `"USD"` means $25.

```json
"budget": {
  "max_list_cost": {
    "amount": "2500",
    "currency": "USD"
  },
  "type": "limit"
}
```